**Q: Hate phone calls. Do the crisis helplines Claude shows have any other way in?**

Often, yes. Many crisis helplines offer text and online chat alongside traditional phone support, and you can use whichever channel feels most comfortable to you. Not every service has all three, so check what's available at the one you pick.

Claude's crisis resources also include an optional digital tool, the safety plan provided by the nonprofit Koko. It's a short, personal plan for getting through moments when thoughts of suicide or self-harm come up. The plan isn't a substitute for crisis support, so if you're in crisis right now, reach a helpline through claude.findahelpline.com, or emergency services if you're in immediate danger.